**Does the ai-governance-legal matter-workspace skill decide where a draft gets saved, or when it's okay to look across matters?**

It decides neither. This skill, from Anthropic's claude-for-legal repository, does not auto-route outputs. It tells the substantive skill, the one doing the legal work, which matter folder is active, and that substantive skill chooses where to write and what goes there. The matter-workspace skill also makes no judgment about whether reading across matters is appropriate. It reads the `Cross-matter context:` flag in the practice-level CLAUDE.md, which is `off` by default, and obeys whatever value it finds.